**I'm new to Claude Managed Agents and my team keeps its skills in our repo. Where should they live so a session finds them, and when does it look?**

Put them in the repository's `.claude/skills` folder and mount that repository. According to Anthropic's announcement of August 7, 2026, any skills in a mounted repository's `.claude/skills` folder are discovered at session start. So there are two conditions to check: the repository is mounted, and the skills sit under that exact path. Timing matters as well, since discovery happens when the session starts, so have the skills in the folder before you begin the session that should use them.